Narrowing a list of Claude Managed Agents on Amazon Bedrock to a window of creation times takes a lower bound and an upper bound, both written as date-time strings and both counted as part of the window. On the beta `GET /anthropic/v1/agents` endpoint, the start of the window goes in `created_at[gte]` and the end goes in `created_at[lte]`; neither one is required.

```
GET /anthropic/v1/agents?created_at[gte]=2026-03-01T00:00:00Z&created_at[lte]=2026-03-31T23:59:59Z
```